The Claude API and Claude Models on Google Cloud (Anthropic managed) share seventeen models for adaptive thinking, where Claude decides per request how much to reason. They are Claude Fable 5.2, 5.1, and 5; Claude Mythos 5.2, 5.1, and 5; Claude Opus 5.6, 5.5, 5, 4.8, 4.7, and 4.6; Claude Sonnet 5.6, 5.5, 5, and 4.6; and Claude Haiku 5.5. The Claude API adds Claude Mythos Preview, which the Anthropic managed Google Cloud offering does not list.